`/reload-plugins` was added to Claude Code in version 2.1.69 (March 5, 2026) as a command that activated pending plugin changes without a restart:

```
/reload-plugins
```

The same version introduced `git-subdir`, a plugin source type. A plugin source of this type pointed to a subdirectory within a git repository.